**Setting a nested body field with the Anthropic Go SDK**

*I'm fairly new to Go. The extra field I need to send isn't at the top level of the JSON. It goes inside another object. Can the Anthropic Go SDK reach in there?*

Yes. The first argument to `option.WithJSONSet()` is an sjson path, meaning it follows the syntax of the `github.com/tidwall/sjson` library, so a dotted path such as `data.last_name` addresses a nested field. The `Foo` types below are made up for illustration and aren't part of the SDK:

```go
params := FooNewParams{
	ID: "id_xxxx",
	Data: FooNewParamsData{
		FirstName: anthropic.String("John"),
	},
}
client.Foo.New(context.Background(), params, option.WithJSONSet("data.last_name", "Doe"))
```

The typed struct supplies the ID and first name, and the option adds `last_name` with the value `"Doe"` inside the `data` object of the request body.